The iMessage plugin is an iMessage channel for Claude Code, and it is listed in the Claude plugin marketplace on claude.com. Its job is to bridge Claude Code to iMessage on macOS. With the plugin installed and configured, a person on a Mac can hold a conversation with Claude inside Messages.app, typing messages there and reading the replies in the same app.